Quality control (QC) procedures in the clinical-trial-protocol skill (Anthropic's anthropics/healthcare repository, protocol Section 10.8) start with edit checks: automated range, consistency and logic checks in the electronic case report form (eCRF). The system generates queries for out-of-range or inconsistent data. All protocol deviations are documented and tracked, and corrective and preventive actions (CAPA) are implemented for recurring deviations. The skill also calls for defined quality metrics, namely query rates, deviation rates, enrollment rates and monitoring findings, which are tracked over time and reviewed at study team meetings.